**Should gateway policies repeat `forceLoginMethod` as a backup?**

*To be extra sure, I was going to add `forceLoginMethod` and `forceLoginOrgUUID` to the policies in our `gateway.yaml`, so the Claude apps gateway reinforces them. Harmless redundancy, surely?*

It isn't harmless. Leave both `forceLoginMethod` and `forceLoginOrgUUID` out of the settings that your gateway policies deliver. With either key included, Claude Code can exit at startup on machines that have an API key, an auth token, or `apiKeyHelper`, and this can happen even after developers sign in.

Set the `"gateway"` value of `forceLoginMethod` in a managed source on the machine instead: `managed-settings.json`, the macOS plist, the Windows HKLM registry, or a policy helper.